A bookkeeper who keeps her accounts on a Windows laptop wants to hand Claude some of her month-end chores, and she would like to check what her setup needs before she tries. She also works on trains, where the signal drops in tunnels.

Claude Cowork has three system requirements. It runs in the Claude desktop app for macOS or Windows, so her laptop qualifies once that app is installed. It requires a paid Claude subscription. It also needs an active internet connection throughout the session, and that condition matters for her commute: the connection has to stay up for the whole session, not only when she starts the task. She should plan her Claude Cowork sessions for places where her connection is steady.